**Q: I'm reading the Zoom plugin's Form Completion Assistant use case and it talks about "tiers" of masking. What are they, and which fields go where?**

The Form Completion Assistant use case belongs to the partner-built Zoom plugin in Anthropic's knowledge-work-plugins GitHub repository. It covers co-browsing with the Zoom Cobrowse SDK, where a support agent views a customer's form to help complete it. Its progressive privacy masking sorts fields by sensitivity into two tiers.

Tier 1 fields are fully masked and never visible to the agent. The examples given are SSNs, passwords and credit cards. Tier 2 fields are masked by default but can be unmasked with consent, and the examples are bank account numbers and tax IDs. Consent therefore opens Tier 2 fields only, while Tier 1 stays hidden throughout.